**Q: The Ableton Knowledge listing shows "Verified". That refers to Anthropic confirming who the developer is, right?**

Yes. "Verified" is the developer tier that the Ableton Knowledge plugin holds in the Claude marketplace, and the marketplace explains the label this way: "Verified plugins come from developers whose identity Anthropic has verified." For this plugin, the developer named on the listing is Ableton.

The stated definition concerns the developer's identity. The same listing still describes Ableton Knowledge as an experimental prototype, says it is not an official Ableton product, and warns that results may be incomplete, outdated or incorrect.